# Interview practice: explaining workload authorization grants

A candidate for an identity engineering role is asked about Claude Managed Agents, where Anthropic sends an OAuth authorization server a workload authorization grant, a signed JWT naming an agent and its organization, in return for an access token to an MCP server. The feature is in beta and available by request.

**"Where do the verification keys come from?"**
From the customer issuer, which is the Anthropic URL in `iss`. First that URL must match one I stored. Then I read `/.well-known/openid-configuration` beneath it, confirm that the `issuer` in the document equals the URL, and retrieve the keys from `jwks_uri`.

**"How do you know which agent is calling?"**
Anthropic sets `agent_id`, for instance `agent_011CYm1BLqPXpQRk5khsSXrs`, and `sub`, which it builds from `tenant` and `agent_id`. I identify the agent by `iss` and `sub` together. One exception matters: inline agents and outcome evaluations carry the session's agent ID in `agent_id`.

**"Does the agent lose access after 45 seconds?"**
No. That limit is the most a grant can live after issue. The access token is a separate credential, and my server states its lifetime in `expires_in`, for example 300.

**"The agent asks for a scope that it isn't allowed. What do you send?"**
No token. I return an ordinary OAuth error; `invalid_scope` and `invalid_grant` are examples. Nothing custom is needed.

**"What changes in the MCP server's token validation?"**
Nothing. The grant checks run at the authorization server. The MCP server validates the resulting access token as it would any other.